A cloud administrator asks a simple question about each of her company's agents: when it runs, who is it acting as? Some teams never named an identity for their agents, and she wonders whether those entries will come back empty.

They won't. In the Anthropic Terraform provider's `anthropic_beta_agents` data source, `items.execution_identity` is the execution principal for runs of the agent, meaning the identity those runs execute under. The attribute is always present. When runs carry no customer-named principal, it is `{"type": "service_account"}`.

```hcl
data "anthropic_beta_agents" "all" {}

output "identities" {
  value = {
    for a in data.anthropic_beta_agents.all.items :
    a.id => a.execution_identity
  }
}
```

The attribute is read-only, so this data source reports the principal for each Claude Managed Agents agent but doesn't change it.